**When an MCP server asks for input mid-task in Claude Code**

An interactive dialog showing form fields or a browser URL is how Claude Code lets an MCP (Model Context Protocol) server collect structured input while a task is under way. This feature is called elicitation, and it arrived on March 14, 2026 in release 2.1.76. For anyone who wants to intercept a response or override it before it goes back, that release supplied the `Elicitation` and `ElicitationResult` hooks.